**Connecting a Python client to an MCP server without starting the server separately**

A Python program does not have to start a stdio Model Context Protocol (MCP) server on its own, because the SDK's `Client` can run the server command. Take the command as a list, use the first item as the command and the rest as arguments, and enter the `Client` on an `AsyncExitStack`:

```python
async def connect_to_server(self, server_command: list[str]):
    server_params = StdioServerParameters(command=server_command[0], args=server_command[1:])
    self.client = await self.exit_stack.enter_async_context(
        Client(
            server_params,
            mode="auto",
            client_info=Implementation(name="mcp-client-python", version="1.0.0"),
        )
    )
```

This code targets the Python MCP SDK 2.4.0 or higher. What makes `Client` launch the server is being handed a `StdioServerParameters` object.